On Monday an ad-bidding team's agent built their Go service with modules from two company domains. On Tuesday a new session failed on the same modules, although the sandbox configuration had not changed.

Each Claude Managed Agents (beta) session gets a fresh Linux container, even when sessions share a cloud environment. Under `limited` networking, the agent must run `go env -w GOPRIVATE=...` in every session, before it fetches modules from hosts outside Anthropic's well-known public list. Those hosts also belong in `allowed_hosts`. Separate several hosts with commas.

If `GONOSUMDB` is set as well, for example for a third host whose version `proxy.golang.org` has cached, it must repeat every `GOPRIVATE` host:

```bash
go env -w GOPRIVATE=go.example.com,mods.example.com
go env -w GONOSUMDB=go.example.com,mods.example.com,cached.example.com
```

Each of these settings turns off verification against `sum.golang.org`, Go's checksum service, so name only hosts the team trusts.